Before approving any new tool for crews who work on power lines, a safety manager asks each vendor how its leadership thinks about risk. He wants the position on record.

For IFS Nexus Black, which builds the Claude-based assistant Resolve for industrial engineers, the position comes from its CEO, Kriti Sharma. "We're working in environments where safety and compliance aren't optional," she said. "If you don't build AI safety-first in our world, lives are put at risk." Her remarks appear in Anthropic's customer story on the company. The same story says that Anthropic's commitment to safe and reliable AI aligns with the operational requirements of industries where system failures have severe consequences. The manager can therefore record two attributed statements: Sharma's view that safety-first design is necessary in these industries, and the story's claim that Anthropic's commitment fits that need.